While provisioning Claude Desktop on third-party (3P) to a pilot group of Windows laptops, administrator Chinedu gets error `0x80073CFF` from the `.msix` package. A colleague suggests switching on Windows Developer Mode everywhere as a workaround.

Developer Mode isn't required. To install Claude Desktop's `.msix` package, Windows policy must allow trusted app packages to install from outside the Microsoft Store, and a provisioning failure with `0x80073CFF` is the cue to check that policy. Chinedu looks in his security baseline for **Allow all trusted apps to install**, which is this policy:

```
ApplicationManagement/AllowAllTrustedApps
```

If the baseline configures it, he sets it to enabled and provisions the package again. The `.msix` package is the install that lets Claude run shell commands in tasks on Windows, so the check belongs before the wider rollout.